**Q: What can Anthropic's side call in my AWS account once EFS storage is set up? List it.**

Two calls: `sts:AssumeRole` and `sts:SetSourceIdentity`. For customer-owned storage on Amazon S3 in Enterprise Frontier Safeguards (EFS, in beta), they come from IAM roles in Anthropic's AWS account whose names start with `anthropic-storage-broker-` or `anthropic-review-broker-`. Their only targets are the setup's roles in the AWS account that holds your bucket, and the setup files allow Anthropic's callers nothing else.

The work in Amazon S3 and AWS KMS happens after that, and it runs as the setup's roles. Those roles are principals in your own AWS account, and the setup file contains the full policy of each one.